**Q: Fastest Claude 5.5 model, in tokens per second?**

Haiku 5.5. In Claude Cookbook latency measurements published November 2, 2026, it was the fastest model in the lineup on the Claude API. All three models ran at medium effort with adaptive thinking and standard speed, meaning fast mode was not used. Haiku 5.5 wrote 581 output tokens per second, Sonnet 5.5 wrote 236, and Opus 5.5 wrote 153.

Those figures describe how quickly tokens arrive, which is different from how quickly a task finishes. In the same measurements Haiku 5.5 wrote 2,492 output tokens per task against Sonnet 5.5's 870, and Sonnet 5.5 had the shorter median task time. Latency also changes with service conditions, so results may not replicate from run to run.